**Testing whether a sender's asserted rights are real**

To learn whether registrations cited in a cease-and-desist letter are active, Claude is directed to USPTO TSDR, EUIPO eSearch and Copyright Office records, flagging those that appear dormant or not in force; for common-law rights, the question is what evidence the letter cites. Four further topics follow: how plausible the confusion, similarity or infringement claim is, overbreadth, timing, and forum, including any opening for a declaratory judgment action. Anthropic's ip-legal cease-desist skill makes this step 2 of its receive mode and describes it as a structured read rather than a legal opinion.